**Q: Our company manages its own encryption keys. I heard Unified Claude can work with that setup now. Is that right?**

Yes. A Claude changelog entry titled "Unified Claude now works with your own encryption keys" announced that Unified Claude works with customer-managed encryption keys, abbreviated CMEK. The term refers to encryption keys that belong to your own organization.

The announcement comes with a condition: it applies to eligible organizations that have set up CMEK. Your company therefore needs to be eligible and to have CMEK already set up for the change to apply. Some features are also off or changed under CMEK, and the page "What CMEK covers on Claude Enterprise" lists them.